**The permission row under the message box in my Claude Desktop tasks has vanished. Where do I switch modes now?**

Open the + menu in the message box and choose Permission mode. Claude Desktop v20.12914.0 (2026-12-31) moved the picker there from the row under the box, in third-party (3P) deployments whose organization allows Auto or Skip all approvals. An icon beside + shows the current mode whenever it is anything but Auto.

You may find other new items in that menu. The same version added files and ready-made prompts from your organization's connectors to the + menu of chats and tasks on your computer, for connectors that offer them.